Diagnostics after edits is one of the two capabilities that a Claude Code code intelligence plugin provides, the plugin being the link between Claude Code and a language server for one language. Whenever Claude edits or writes files that the server handles, the errors and warnings that the server reports are passed to Claude. A type error, missing import or syntax error that Claude introduced becomes visible to it with no compiler run. This works in terminal sessions and not in cloud sessions.